Anyone in legal ops, or anyone searching for skills, is directed by the Claude for Legal QUICKSTART.md to the command `/legal-builder-hub:registry-browser` in the `legal-builder-hub` plugin. On the law school side, Anthropic's collection offers one plugin for each of two roles. A student begins with `/law-student:cold-start-interview` after installing `law-student`, while a clinic supervisor begins with `/legal-clinic:cold-start-interview` after installing `legal-clinic`.